**Postponing the S3 bucket for Enterprise Frontier Safeguards on Bedrock**

*We're short on time this sprint. EFS already reads `enabled` in Amazon Bedrock, so could we send traffic now and attach a bucket next month as cleanup?*

The bucket is what makes Enterprise Frontier Safeguards (EFS) live, so traffic sent before you connect it isn't running under EFS. On Amazon Bedrock, where EFS is in beta, the `enabled` status can appear before your own Amazon S3 bucket is connected. In that gap, Bedrock keeps copies of your prompts and responses in storage that AWS manages, and that arrangement is not EFS.

Claude Opus 5.6 is a special case: it needs no bucket if AWS confirms that zero data retention is on for that model. For other models, ask AWS before using them without a bucket.